**Where `session.usage` sits in the event sequence**

The `session.usage` event in Claude Managed Agents (beta) holds a fixed position: a session sends one immediately before it goes idle, whatever the stop reason. Its content is a snapshot of cumulative usage and tracked list cost, meaning consumption priced at public list rates. The event is visible both on the live session stream and in the events list. Reaching a budget is one way to go idle, so a `session.status_idle` event whose `stop_reason` is `budget_reached` always follows directly after a `session.usage` event.